# Code Review: Plugin Changes in a Claude Code Settings File

A pull request edits these plugin settings for Claude Code. Keys are plugin ids, written as a name, `@`, and the plugin's origin.

```json
{
  "enabledPlugins": {
    "lint-dir@skills-dir": true,
    "house-style@synced": false
  }
}
```

The description adds that the team's marketplace, its plugin catalog, is moving to a new source and being renamed `synced`.

**Comment 1, on `lint-dir@skills-dir`.** The folder at `.claude/skills/lint-dir/` contains `.claude-plugin/plugin.json`, so the origin is right. The name is wrong. That manifest's `name` is `lint-helper`, and for `@skills-dir` and `@inline` plugins the id takes the manifest's `name`. Marketplace plugins differ, since they use the entry name in `marketplace.json`. The key should be `"lint-helper@skills-dir"`. Once corrected, `true` overrides the manifest's `defaultEnabled`, which would otherwise decide whether the plugin is on.

**Comment 2, on `house-style@synced`.** This origin means the plugin was turned on for a claude.ai account, by the user or the organization, and then downloaded by Claude Code. Such a plugin is on unless settings set it to `false` or the manifest sets `defaultEnabled: false` where that applies. Please confirm whether the organization marks it as required, because disabling a required plugin yourself has no effect.

**Comment 3, on the rename.** This one blocks the merge. `synced` is a reserved origin name, as are `inline`, `skills-dir`, and `builtin`, and no marketplace can take any of them.

**Comment 4, on the new source.** Changing a declared marketplace's source in settings is supported. Claude Code notices the change in its background check after a session starts and re-fetches from the new source.